**The config file behind use-case-triage**

`~/.claude/plugins/config/claude-for-legal/privacy-legal/CLAUDE.md` is the configuration file that the `use-case-triage` skill, in Anthropic's claude-for-legal Privacy Counsel plugin, tells Claude always to read before triaging. The privacy impact assessment (PIA) trigger criteria, regulatory footprint and privacy policy commitments recorded there are treated as authoritative. The skill gives its reason in these words: "Generic privacy law reasoning is not a substitute for what this company has actually committed to."